**I asked Claude to wrap its summary in `<summary>` tags, but the closing tag never shows up. Is my response being cut off?**

If your request includes `stop_sequences=["</summary>"]`, a missing closing tag is expected. Passing that argument to `client.messages.create` in the Anthropic Python SDK tells Claude to stop generating as soon as the summary is complete, and the stop sequence trims `</summary>` from the returned text.

```python
response = client.messages.create(
    model="claude-sonnet-5-5",
    max_tokens=8192,
    messages=[{"role": "user", "content": prompt}],
    stop_sequences=["</summary>"],
)
```

Your parsing code therefore only has to deal with the opening `<summary>` tag. The Claude Cookbook summarization guide works this way: it discards everything up to and including the opening tag and keeps the rest.